Every few months, the scheduling assistant at a regional theater loses its link to the box office database, and nobody has touched the servers. The team traces the outage to a date on a credential.

In a Claude Enterprise MCP tunnel stack, the tunnel client reads its connect token when it starts. Soon after that token expires, the client disconnects. Revocation has the same result: an install of the stack drops its connection when the token it uses is revoked.

Two habits follow. First, note each token's expiry date and move every install to a fresh token before that day arrives. Second, remember that the token is read at startup, so the switch involves starting a tunnel client that picks up the new value. Only once no install depends on the old token should an Owner revoke it.